Signed `compaction` blocks are portable across models. Such a block is the summary that Claude API on-demand compaction (beta `compact-2026-09-04`) returns. Any model that supports the beta accepts it, and the requests that carry it may use a `system` prompt or `tools` list different from the ones it was written under. That portability covers the block alone. The `thinking` blocks in the kept turns, meaning the turns that follow the summary, must meet tighter conditions to keep verifying, so an accepted block is no proof that their reasoning is still valid.